**Q: I'm new to this. I have a Claude Haiku 5.5 extraction pipeline and a Claude Sonnet 5 agent, and I'd like both to get guidance from another model. Do they need separate choices?**

One choice can serve both. You want the Claude API's advisor tool (beta), in which your working model, the executor, consults an advisor model. Claude Haiku 5.5 (`claude-haiku-5-5`, suited to high-volume, latency-sensitive jobs like classification, extraction and routing) and Claude Sonnet 5 (`claude-sonnet-5`) accept an identical set of 15 advisors:

- Claude Mythos and Claude Fable, each at 5.2, 5.1 and 5
- Claude Opus 5.6, 5.5, 5, 4.8 and 4.7
- Claude Sonnet 5.6, 5.5 and 5
- Claude Haiku 5.5

Avoid Claude Opus 4.6 and Claude Sonnet 4.6, which can advise neither executor.